Site coordinator Greta at a construction company saves drawings from the company's document system to her desktop and later carries the revised versions back by hand. She wonders whether the Claude app could move the files itself.

Her administrator should review the file keys in the Connectors category of Claude Desktop on 3P (third-party deployments). `mcpFileUploadsEnabled` allows file uploads to managed MCP (Model Context Protocol) servers, and `mcpFileDownloadsEnabled` allows file downloads from them; both concern managed servers specifically. `mcpFileMentionsEnabled` lets members add files with @. A fourth key in the category, `mcpAppWidgetsEnabled`, is named "Interactive content" in the app.

All four managed-configuration keys also work with the Admin Console. They can otherwise be set in an MDM (mobile device management) profile or the local configuration file, or returned from a bootstrap server, unless a label in the key's entry says otherwise.